**Case study: A Google Play subscriber upgrades to Claude Ultra**

Tomás is a freelance analyst whose Claude subscription runs through Google Play. Much of his week goes into client reports, budget spreadsheets, and presentations, and he also maintains a small script that calls the Claude API. He is considering the Ultra plan, Anthropic's paid plan for individual consumers.

Two benefits match his work. On Ultra he can hand Claude longer, multi-step tasks, including reports, spreadsheets, and presentations, and Claude continues with them in the background while he does something else. The plan also includes monthly credits for the Claude API, which is relevant to his script.

His first question is cost. The $200 per month price applies to web subscriptions only, and mobile pricing may vary by app platform, so Tomás checks the amount shown on his platform instead of assuming the web figure. Prices and plans are also subject to change at Anthropic's discretion.

His second question is what happens to the time left on his current plan. Because he subscribed through Google Play, he is charged Ultra's full price when he upgrades. The unused value of his earlier plan is not lost: it becomes extra days on Ultra. As a result, his renewal date lands a few days later than a full month from the upgrade.